Jun wrote a prompt that sorts incoming bike-repair requests by urgency. It worked on the three messages he tried by hand, then stumbled on a customer who described two problems in one rambling note. He has no idea how many other surprises are waiting.

Anthropic's Evaluation tool for prompts is aimed at this gap. The evaluation output in the Claude Cookbook's retrieval augmented generation guide, published July 2, 2024, names two key benefits. The tool helps identify edge cases, the unusual inputs where a prompt might falter. It also helps ensure consistent performance across different test inputs. Jun's rambling message is an edge case, and his three-message spot check said little about consistency. He can gather a varied set of requests, including short ones, long ones and those with several problems, and use them as test cases for his prompt in the Evaluation tool.